Members of an online book club want a recap of each week's discussion guide, with every point traceable to the guide's wording. The developer has a Python backend and needs the smallest request that does this.

Citations on the Claude API fit, since they return the exact passages behind each claim. One user message carries a `document` block followed by a text block with the instruction:

```python
client = anthropic.Anthropic()

response = client.messages.create(
    model="claude-opus-5-6",
    max_tokens=1024,
    messages=[
        {
            "role": "user",
            "content": [
                {
                    "type": "document",
                    "source": {
                        "type": "text",
                        "media_type": "text/plain",
                        "data": guide_text,
                    },
                    "title": "Week 3 Guide",
                    "context": "Written by the club moderator.",
                    "citations": {"enabled": True},
                },
                {"type": "text", "text": "Summarize this document."},
            ],
        }
    ],
)
print(response)
```

`guide_text` is the guide as a string. `title` and `context` are optional, and neither is cited from. The response holds multiple text blocks with citations attached.